According to Anthropic's article "Building AI agents for startups", startups that get early wins with agents follow a consistent pattern. They pick one high-impact problem where automation would free up their most stretched resource. The article's examples are candidate screening that consumes founder time, support requests that pile up, and lead qualification that keeps sales teams from real prospects.